**Prerequisites for connecting an Idira SWA workload to the Claude API?**

For Workload Identity Federation with Idira Secure Workload Access (SWA), have these in place on the Idira side, the host and the Claude side:

- **Trust domain:** an SWA trust domain containing a node group that assigns a SPIFFE ID (the workload's identity name) to your workload.
- **Agent:** the SWA Agent running on the host where the workload lives.
- **Console access:** permission in the Claude Console to create service accounts, federation issuers and federation rules.

Also look at the token lifetime on the trust domain. Its `jwt.token_ttl` needs to be `3600` seconds or lower, since Anthropic by default refuses longer-lived JWT-SVIDs, the tokens that SWA issues to workloads.